The Claude Platform use case guides are in-depth production guides. They explain how to build common use cases with Claude, and their overview page is at https://platform.claude.com/docs/en/about-claude/use-case-guides/overview. Two traits define them among Anthropic's learning resources: they treat their subject in depth, and they are written with production in mind.